**Q: Schema for a Claude tool that returns category names with scores?**

Use an array of objects. The Claude Cookbook's recipe on structured JSON extraction with tool use (April 3, 2024; Anthropic Python SDK, `claude-haiku-5-5`) defines a tool called `print_classification` with this `input_schema`, the part of the tool definition that sets the JSON shape:

```python
"input_schema": {
    "type": "object",
    "properties": {
        "categories": {
            "type": "array",
            "items": {
                "type": "object",
                "properties": {
                    "name": {"type": "string", "description": "The category name."},
                    "score": {
                        "type": "number",
                        "description": "The classification score for the category, ranging from 0.0 to 1.0.",
                    },
                },
                "required": ["name", "score"],
            },
        }
    },
    "required": ["categories"],
},
```

The top-level `categories` array is required. Every item in it needs a string `name` and a numeric `score`, and the score's 0.0 to 1.0 range is given in its description.